The Claude Desktop import, which copies chats and projects from Claude for Government Web, can fail. The first response to a failure is to run the import again. If repeated attempts keep failing, or if something is missing afterward, ask your administrator. Keep in mind that projects other people shared with you never come over in this import.